**Must every checkpoint update go through a consistency proof, even when the one I hold covers zero entries?**

No, that case is the exception. If the checkpoint you hold for your Access Transparency transparency log (beta) has tree size 0, it describes the empty log, and every log extends the empty log. A consistency proof, which shows that a newer checkpoint extends an older one, would have nothing to establish. Adopt the latest checkpoint directly.

Calling the Compliance API anyway does not work: `GET /v1/compliance/transparency_log/consistency` returns `400` for any `from` below 1. Branch before the request, as in this Python sketch:

```python
needs_consistency_proof = held_tree_size >= 1
```

Once you hold a checkpoint of tree size 1 or more, request the proof with that size as `from`.